Wen is writing a server for a recipe database, and her first draft broadcasts every change to every connected client: new tools, edited prompts, updated files. One tester's app only cares about tools and is flooded with messages it never asked for.

Under the Model Context Protocol (MCP), specification version 2026-07-28, the client decides what it hears. A client opens a subscription, which is a long-lived notification stream, by sending a `subscriptions/listen` request whose `params` include a `notifications` filter naming the event types it wants. The server MUST NOT send notification types that the client has not explicitly requested.

The tester's app sends this inside `params`:

```json
"notifications": {
  "toolsListChanged": true
}
```

Wen's server has to store that filter for the subscription and check it before sending, so prompt and resource notifications never reach this stream.